**Showing a Salesforce picklist label, and other SOQL functions**

When a SOQL query should return a picklist's label and not its API value, the function to use is `toLabel()`. It sits beside `convertCurrency()`, `CONVERTTIMEZONE()` and `FORMAT()` in the function list kept by the salesforce plugin of Anthropic's claude-tag-plugins repository. Work with calendar periods, fiscal periods, days and hours is handled by the date functions in the same list, among them:

```
CALENDAR_YEAR()   CALENDAR_MONTH()   CALENDAR_QUARTER()
FISCAL_YEAR()     FISCAL_QUARTER()
DAY_IN_WEEK()     DAY_ONLY()         HOUR_IN_DAY()
```